**Getting raw audio per user, mixed or shared in the Zoom Video SDK**

When a Windows app on the Zoom Video SDK needs raw audio tied to one particular participant, only one of the delegate's three raw audio methods supplies the user along with the `AudioRawData*`:

```cpp
void onOneWayAudioRawDataReceived(AudioRawData* data,
                                  IZoomVideoSDKUser* user) override {
    // Called with audio from specific user
}
```

For the combined sound of all participants, the `IZoomVideoSDKDelegate` method is `onMixedAudioRawDataReceived(AudioRawData* data)`. Shared audio goes to `onSharedAudioRawDataReceived(AudioRawData* data)`.